Something differs between Farah's laptop and the deployed container, and she suspects the agent is running with another model or a different set of tools. As the platform administrator, she would rather not open a shell in the container to find out.

The Python Claude Agent SDK emits an `init` SystemMessage at the start of each turn, and the server in the Claude Cookbook's "Hosting your agent" notebook streams it as the first `event: message`. It reports `cwd`, `session_id`, `tools`, `mcp_servers`, `model`, `permissionMode`, `slash_commands`, `apiKeySource`, `claude_code_version`, `output_style`, `agents`, `skills` and `plugins`.

In the notebook's sample run, the values included:

```
"cwd": "/app"
"mcp_servers": []
"model": "claude-sonnet-4-6"
"permissionMode": "default"
"apiKeySource": "ANTHROPIC_API_KEY"
"output_style": "default"
```

Farah sends any prompt to `/sessions/{session_id}/messages`, reads the first event, and compares these fields with what she expected.